To spare users from answering the same company questions in each of Anthropic's `claude-for-legal` plugins, the answers are stored once at `~/.claude/plugins/config/claude-for-legal/company-profile.md`. When `ai-governance-legal` is the first plugin a user sets up, the questions are asked and the file is written according to `references/company-profile-template.md`. When the file is already there, a one-line confirmation is shown, and a confirmed profile sends the interview straight to plugin-specific questions. Both paths are laid out in that plugin's `cold-start-interview` skill.